**The `schema` option and plain JavaScript in workflow scripts**

`schema` is one of the options accepted by `agent(prompt, options)`, the call that spawns a subagent in a Claude Code dynamic workflow script. It takes a JSON schema and forces the agent to return structured output, such as a fact-check verdict. Between phases, the script handles those results with plain JavaScript, which costs zero tokens. In the Claude Cookbook fact-check example, verifier agents return structured verdicts, and ordinary code routes only the confirmed ones to skeptic agents. Filtering, deduplication, merging and loops work the same way.